# How to upgrade a Docker Compose MCP tunnel that sits behind a forward proxy

This procedure covers a Claude Enterprise MCP tunnel on release 3.0.0 or later, run with Docker Compose on a single host, whose images were rebuilt to include a forward proxy's certificate authority (CA). Run the commands in the install's deployment directory. If the install has a name other than `mcp-tunnel`, substitute that name throughout. With several installs of the tunnel stack, repeat all five steps for each.

1. **Verify the release.** Check its signatures and provenance first. Until it passes, `.env` and every other file stay as they are.

2. **Rebuild your images.** Any image to which you added the forward proxy's CA has to be rebuilt on the new release. Pin the digests that the rebuild produces.

3. **Prepare `.env`.** Consider `PROXY_IMAGE` and `TUNNEL_CLIENT_IMAGE` one at a time. An image that you pinned in step 2 is kept as it is. Any other image gets the new release's digest. Both values must carry a digest that you either verified or built. This matters beyond the upgrade itself, because the daily renewal also runs the image that `PROXY_IMAGE` names.

4. **Apply the change.** A single Docker Compose host can go on serving during the upgrade if you use the no-gap procedure for applying a change. If that isn't required, use the ordinary procedure.

5. **Test.** Confirm that the tunnel works by making a tool call through it.

An install that never added a CA to its images has nothing to rebuild in step 2, so both variables simply take the verified digests in step 3.